**Client-side tool use: actions and dynamic lookups**

Client-side tool use adds two abilities to a customer support agent built on the Claude API: taking actions and retrieving information dynamically. "Client-side" means that Claude signals which tool to use and with which arguments, and the developer's application carries out the work. Adding it begins with a list of the external tools or APIs that the prompt should use. In Anthropic's car insurance example, that list starts with a single entry, a tool named `get_quote` that calculates a monthly premium.